A bioinformatics engineer reviewing a workflow for his team asks which instruction files a research-only run actually opens, and when. In the clinical-trial-protocol-skill from Anthropic's anthropics/life-sciences repository, each step is a subskill, an independent Markdown file of instructions in the `references/` directory. The Research Only workflow runs just two of them:

- Step 0: `references/00-initialize-intervention.md`, which collects intervention information.
- Step 1: `references/01-research-protocols.md`, which covers clinical research and FDA guidance.

The skill tells Claude to read each subskill file only when its step is ready to execute, not before. Its stated reason is that pre-reading all subskills wastes context and memory. Claude is also told to check the metadata and skip any step already marked complete, showing "✓ Step [X] already complete".